403 Forbidden comes back whenever a logistics-software developer's tool asks Claude's Compliance API for a list of users, although the same `sk-ant-admin01-...` key fetches the Activity Feed normally.

The key type is the limit. That prefix marks a Console Admin API key, created in the Claude Console. On the Compliance API it can reach the Activity Feed, with the `read:compliance_activities` scope, plus Safety Cases and Safety Notices if it was created while the Safety Cases API was available. An endpoint needing any other scope returns 403 Forbidden.

User listings require `read:compliance_user_data`, which a Console Admin API key cannot carry, so making another one changes nothing. The call needs a Compliance Access Key (`sk-ant-api01-...`) with that scope, which a primary owner or organization owner creates in claude.ai. Those keys are available only to organizations that are part of a Claude Enterprise tenant.